# Design note: configured and reported MCP servers in the Python Agent SDK

The Python Agent SDK has two unions that describe MCP server configurations, and code that stores or displays them should keep the two apart.

`McpServerConfig` is the form you write. It has four members: `McpStdioServerConfig`, `McpSSEServerConfig`, `McpHttpServerConfig` and `McpSdkServerConfig`.

`McpServerStatusConfig` is the form that `get_mcp_status()` on `ClaudeSDKClient` reports back. It has five members:

```python
McpServerStatusConfig = (
    McpStdioServerConfig
    | McpSSEServerConfig
    | McpHttpServerConfig
    | McpSdkServerConfigStatus
    | McpClaudeAIProxyServerConfig
)
```

The stdio, SSE and HTTP shapes are shared by both unions. The unions differ in two places.

First, an in-process server is reported as `McpSdkServerConfigStatus`, the serializable version of `McpSdkServerConfig`. It keeps `type` (`"sdk"`) and `name` and drops the in-process `instance`. A reported SDK config therefore lacks a field that `McpSdkServerConfig` requires.

Second, the report can contain `McpClaudeAIProxyServerConfig`, which covers servers proxied through claude.ai. Its fields are `type` (`"claudeai-proxy"`), `url` and `id`, and the last two are strings. This variant is output-only and has no counterpart in `McpServerConfig`.

The reported configuration arrives in the `config` field of an `McpServerStatus` entry. That field is optional, as are `serverInfo` (the server's name and version), `error` (the message when a connection failed), `scope` (the configuration scope) and `tools` (entries with `name` and `annotations`). A display layer should handle an entry with no `config` at all, and it needs a branch for each of the five reported variants.